**I assumed unified Claude only became generally available when it was switched on by default for Enterprise. Is that right?**

No, those were two separate steps. According to Anthropic's Claude changelog, unified Claude, which brings chat and Claude Cowork together, has been generally available since October 23. The default-on change for Claude Enterprise applied to a feature that was already generally available. What that change did was turn unified Claude on by default for eligible existing Enterprise organizations whose admins hadn't turned it on or off. October 23 is therefore the general availability date that the changelog gives, and it should not be read as the date of the Enterprise default.